**New to Bedrock here. I have an Amazon Bedrock API key. Which environment variable does Claude Code read it from?**

Use `AWS_BEARER_TOKEN_BEDROCK`. That variable holds an Amazon Bedrock API key, and Claude Code uses it for authentication. On macOS, Linux or WSL, export it before you launch:

```bash
export AWS_BEARER_TOKEN_BEDROCK="your-bedrock-api-key"
claude
```

The export line prints nothing when it succeeds, and a variable set this way lasts only for that terminal session. To have it apply every time `claude` runs, add the line to your shell's profile file or place the variable under the `env` key in a `settings.json` file.